**Which model IDs accept `search_result` blocks? I'd like to know if Haiku is an option or if I need Opus.**

Haiku works. Search result blocks, which let Claude cite your own content, are supported on these Claude models:

- Haiku: `claude-haiku-5-5`, `claude-haiku-4-5-20251001`
- Sonnet: `claude-sonnet-5-6`, `claude-sonnet-5-5`, `claude-sonnet-5`, `claude-sonnet-4-6`
- Opus: `claude-opus-5-6`, `claude-opus-5-5`, `claude-opus-5`, `claude-opus-4-8`, `claude-opus-4-7`, `claude-opus-4-6`, `claude-opus-4-5-20251101`
- Fable: `claude-fable-5-2`, `claude-fable-5-1`, `claude-fable-5`
- Mythos: `claude-mythos-5-2`, `claude-mythos-5-1`, `claude-mythos-5`, `claude-mythos-preview`

That makes twenty models across five families. Note that the two 4.5 entries, for Haiku and Opus, use dated IDs. Whichever model you pick, citations on the blocks are off by default, so set `"citations": {"enabled": true}` on each one.